Rafael leads a small team behind a research assistant app. His weekly chart shows a single "tokens" line, which tells him nothing about how much was input, how much was output, or how often the assistant searched the web.

The chart's data comes from Get Messages Usage Report, the legacy endpoint at `GET /v1/organizations/usage_report/messages`, and the detail is already in the response. Every item in a time bucket's `results` array has these fields:

- `uncached_input_tokens`: uncached input tokens processed.
- `cache_read_input_tokens`: input tokens read from the cache.
- `cache_creation`: an object counting input tokens for cache creation.
- `output_tokens`: output tokens generated.
- `server_tool_use.web_search_requests`: the number of web search requests made.

Rafael plots the token fields separately and gives web searches their own axis, since that figure counts requests. A new integration should use `GET /v1/organizations/analytics/usage` instead.